Every feature at Kwame's startup moves through the same sequence: it is planned, coded, tested and shipped. As the technical founder, he wants the agents in his Claude Code plugin to mirror that sequence, each with expertise in its own step.

The plugin-structure skill in Anthropic's plugin-dev plugin has a pattern for this. Its component-patterns reference describes workflow-based agent organization, which arranges agents by workflow stage, with one agent per stage:

```
agents/
├── planning-agent.md      # Planning phase
├── implementation-agent.md # Coding phase
├── testing-agent.md       # Testing phase
└── deployment-agent.md    # Deployment phase
```

The reference lists three uses: sequential workflows, stage-specific expertise and pipeline automation. It presents the pattern alongside two others, organization by role and organization by capability. Since Kwame's dividing line is the stage of the process, the workflow-based layout matches, and his four steps line up with the four example files.